Code that sends Messages API requests to both older and newer Claude models cannot attach a geography choice to all of them. Models released before the 4.6 generation return a 400 error when the request carries one. Claude 4.6 and later models, for instance `claude-sonnet-4-6`, `claude-haiku-5-5`, `claude-opus-4-6` and `claude-opus-5-6`, accept it. The parameter in question is `inference_geo`, which sets where model inference runs, and it has to be left out of requests to the earlier models.